**What should go in the user message when pre-warming Claude's prompt cache? Can I leave it blank?**

Don't leave it blank. In a cache pre-warm request on the Claude API, sent with `max_tokens: 0` to load a prompt into the cache early, the placeholder user message can be any string that has non-whitespace content. An empty string or a run of spaces doesn't meet that condition. A single word is enough:

```json
"messages": [{"role": "user", "content": "warmup"}]
```

The model reads the placeholder but never answers it, so it needn't be a meaningful question. Keep the `cache_control` breakpoint off this message and on the shared system prompt or tool definitions.